A solar installer's field app must consult the company's wiring notes for every technician question, with no exceptions. The developer has defined a custom tool, `search_knowledge_base`, whose hits return to Claude as `search_result` content blocks, and wants the lookup guaranteed.

Setting `tool_choice` in the first Claude Messages API call forces the tool, so retrieval runs every time. The `tool_use` block, which is Claude's request to run the tool, is not always first in `response.content`, so the code iterates to find it. In the Python SDK, with `knowledge_base_tool` as the tool definition:

```python
response = client.messages.create(
    model="claude-opus-5",
    max_tokens=1024,
    tools=[knowledge_base_tool],
    tool_choice={
        "type": "tool",
        "name": "search_knowledge_base",
        "disable_parallel_tool_use": True,
    },
    messages=[{"role": "user", "content": "Where does the isolator switch go?"}],
)

tool_use = next((block for block in response.content if block.type == "tool_use"), None)
if tool_use is not None:
    tool_result = search_knowledge_base(tool_use.input["query"])
```

The function `search_knowledge_base` is the application's own search logic.